Two problems led Anthropic to stop making users choose between its tools, by the company's own account of September 16, 2026. Users said that deciding where a task belonged was frustrating, and what they began in one tool didn't carry over to the other. The tools were Claude Cowork, originally a separate space for bigger work, and Claude Design, originally for visual work. Their capabilities were brought into the one Claude that also handles chat.